**The Cloud tab in the Claude Code VS Code extension**

The **Cloud** tab lists cloud sessions, the ones you started on claude.ai, so you can continue them on your computer. It appears in Session history and in the sessions list of the Claude Code VS Code extension, and using it requires signing in with a claude.ai subscription. Before v2.1.333, the tab is labeled **Web**. Selecting a session makes the extension download a copy of the conversation history. Changes you make after resuming don't sync back to claude.ai.